**Is `--dangerously-skip-permissions` different from the `bypassPermissions` mode? And if I use it on a background session, does it reset after a restart?**

They are the same thing. In Claude Code, `--dangerously-skip-permissions` skips permission prompts and is equivalent to `--permission-mode bypassPermissions`, so these two commands start equivalent sessions:

```bash
claude --dangerously-skip-permissions
claude --permission-mode bypassPermissions
```

As for restarts, don't count on a reset. For a session started with `--bg`, the flag that launches it as a background agent, the mode persists when the supervisor restarts the session. A background session that you launched with prompts skipped comes back in `bypassPermissions` mode after such a restart.